When an organization checks which model its prioritized Claude API capacity covers, the answer is one particular model version, such as Claude Sonnet 4.6 or Claude Haiku 4.5. That version is written into the organization's Priority Tier commitment, the agreement that reserves per-minute input and output token capacity for a set period. These agreements can no longer be bought, and those already in place remain usable until the contract ends.